**Defining site rules when the agent is created**

You want searches limited to `docs.example.com` and `arxiv.org`, and you want fetches never to hit `ads.example.com`. With the Python SDK for Claude Managed Agents (beta header `managed-agents-2026-04-01`), write one dictionary per tool, identify each tool by `name`, collect them under `configs` of the agent toolset, and hand the result to `client.beta.agents.create` as `tools`.

```python
tools = [
    {
        "type": "agent_toolset_20260401",
        "configs": [
            {"name": "web_search", "allowed_domains": ["docs.example.com", "arxiv.org"]},
            {"name": "web_fetch", "blocked_domains": ["ads.example.com"]},
        ],
    }
]

agent = Anthropic().beta.agents.create(
    name="Research Agent", model="claude-opus-5-6", tools=tools
)
```